**Creating, editing and removing a Zoom webinar**

To make a new webinar through the Zoom Meetings API, send a POST to the user's collection, `/users/{userId}/webinars`; that operation is `webinarCreate`, and a GET on the same path (`webinars`) lists the user's webinars. Once a webinar exists, requests move to `/webinars/{webinarId}`: GET fetches it (`webinar`), PATCH edits it (`webinarUpdate`) and DELETE removes it (`webinarDelete`). A status change has its own path and method, `PUT /webinars/{webinarId}/status`, named `webinarStatus`. These entries appear in the Meetings reference of the partner-built Zoom plugin in Anthropic's knowledge-work-plugins repository.